Give your attestation handler a fallback branch. Five `action` values on the Anthropic Compliance API activity `org_security_control_attestation_updated` have their own Open Cybersecurity Schema Framework (OCSF) 1.6.0 mapping: `attested`, `changed`, `renewed`, `cleared` and `lapsed`. For anything else, write `99` (Other) to `activity_id` and `300499` to `type_uid`. In that branch, also place the `action` value itself in `activity_name`.